**Claude Code v2.1.224 as the floor for self-hosted testing**

Version 2.1.224 is the oldest Claude Code release that can take part in a scripted test of a self-hosted environment (public beta, Team and Enterprise plans). The floor applies on both sides: to the runner itself, and to the Claude Code installation on whichever machine executes the test script. On the script side, the reason is the pair of dispatch flags, `--environment` and `--ref`, which require v2.1.224 or newer.